Wind-turbine sensors feed a maintenance assistant built on Claude Platform on AWS. Every reading passes through the model, and token use climbs with each turbine added. The engineer wants the averaging done in code first.

With programmatic tool calling, Claude writes a script that calls the sensor tool inside a code execution container and aggregates the readings before they reach its context window. The engineer adds the code execution tool (`code_execution_20260120` or later) to a Messages API request and selects a model supported on Claude Platform on AWS:

- Claude Fable 5.2, 5.1 or 5
- Claude Opus 5.6, 5.5, 5, 4.8, 4.7, 4.6 or 4.5
- Claude Sonnet 5.6, 5.5, 5 or 4.6
- Claude Haiku 5.5

The Mythos family is absent. Claude Mythos 5.2, 5.1, 5 and Mythos Preview are not listed for this feature on that platform.